Kenji's company hosts an internal Git server that the corporate proxy can't reach. Following an update, the desktop app on developers' machines had trouble with that server over HTTPS.

Claude Desktop v20.24353.0 (2027-01-05) changed the app's own Git traffic over HTTPS to use the proxy that `egressProxyUrl` or `egressProxyPacUrl` names. Sessions also began using that proxy when the proxy script answers slowly.

The remedy is to list hosts that the proxy can't carry, such as Kenji's Git server, in `NO_PROXY` in Claude Code's managed settings. One caution applies: if `NO_PROXY` would be his first managed setting, adding it can turn off other policies. In that case he should follow the documented procedure "Add a key to Claude Code managed settings" when he makes the change.